Picture an agent on Claude Managed Agents that runs a `bash` command partway through a job. Where does that tool call execute? If the developer has left the infrastructure to Anthropic, it executes inside a sandboxed container provisioned for that session (that one run of the agent). If the developer has supplied their own worker, it executes there. Getting the second behavior requires an environment of the `self_hosted` kind.